**When is it worth showing Claude sample arguments for a tool, and what does it cost me?**

Samples pay off most on complex tools: those with nested objects, optional parameters or format-sensitive inputs. In the Claude API you supply them through `input_examples`, an optional field on the tool definition that holds concrete, valid inputs.

The price is paid in input tokens, because the examples are placed in the prompt alongside the tool schema. Expect about 100 tokens for an example with a few flat values and about 200 for one with nested objects. Three nested examples would therefore add roughly 600 tokens. A clear `description` still matters most, so write that first and add examples where the input is complex.